**Q: I've scripted Railway for a while, and my understanding is that the Railway plugin for Claude Code goes through the command-line tool first and only uses the API when it needs to. Is that accurate?**

That is accurate. The Railway plugin for Claude Code follows what its marketplace listing calls a CLI-first approach, where CLI means command-line interface. It uses the `railway` CLI with JSON output, and the listing gives reliable automation as the purpose of that choice. For advanced operations, the plugin falls back to Railway's GraphQL API. The `railway` CLI is the primary route and the GraphQL API is the fallback.